**Why clearing is the wrong answer to a loading problem**

Deleting a comment irreversibly and still facing the same notice on every attestation is a possible outcome of clearing at the wrong time in claude.ai. Keep the attestation and begin with a page reload and another attempt. Should the notice persist, the attestation still stays, and the matter goes to the Anthropic account team. This guidance is for the Security posture message "This attestation may have a comment that couldn't be loaded."